**Fast mode (`/fast`) on Claude Models on Google Cloud**

Fast mode, the Claude Code feature behind the `/fast` command, was added for Claude Models on Google Cloud (Anthropic managed) in Claude Code 2.1.352. It covers Opus 5.5 and the newest Fable. Claude Desktop is excluded from the addition. If fast mode is refused, Claude Code falls back to standard speed.

```
/fast
```